**Q: I heard that Claude for M365 passes usage data to Segment. Is that still happening?**

That information is out of date. Until September 23, 2026, Anthropic's server sent the add-in's usage events to Segment, a third-party analytics service. Those events included the text of rating comments and any job role that a user typed during onboarding or in a later survey.

Usage events now go to Anthropic rather than to a third party. This concerns usage events specifically: error reports and the session records that count sessions and crashes are a separate kind of data, which goes to Sentry.